**Q: Every `thinking` block I get back from `claude-opus-5-6` is blank, and my silence counter keeps climbing. I have `display` set to `"omitted"`. Is that related?**

**A:** Yes, that setting is the cause. Under `"omitted"`, all thinking blocks arrive empty, so a counter that looks at thinking text to decide whether Claude said anything produces a wrong number. Switch to `"updates"`, which is in beta under `thinking-display-updates-2026-08-18`:

```python
thinking={"type": "adaptive", "display": "updates"}
```

In that mode the rule is simple: a `thinking` block that has text in it is a progress update, and you can show it to the user. Your Python loop can print it and treat that step as one where Claude spoke, which keeps the count of silent steps accurate.